**The mock #releases feed in Anthropic's On-Call Kit**

The On-Call Kit, published on GitHub as `anthropics/oncall-kit`, puts Claude in a team's incident channel, where it investigates an alert and posts a first-pass diagnosis for a human to act on. Among the repository's files is `test-fixtures/corpus/releases-feed.md`, a short excerpt of an imaginary #releases channel. Its heading marks it as fictional, and none of its lines record something that really happened. The file reads:

```
# #releases feed (FICTIONAL — test fixture, excerpt)

[2026-05-16 21:55] deploy: merge-coordinator v2.31 → prod
[2026-05-17 16:10] release r-4412 → prod           # onset of INC-2030 errors 16:12; alert 16:52
[2026-05-23 11:02] config: skip-filter rules updated (PR #8811)
[2026-05-30 09:40] deploy: merge-coordinator v2.32 → prod
[2026-06-17 23:30] node image bump: gpu-pool → v2026.06c
[2026-06-28 12:44] forward-fix for PR #8804 merged (build green)
[2026-06-29 08:15] deploy: merge-coordinator v2.33 → prod
```

Every entry opens with a bracketed date and time. The seven lines cover five kinds of change. Three are deploys of a made-up `merge-coordinator` to prod, at versions v2.31, v2.32 and v2.33. One is a release, `r-4412`, and one is a config change to skip-filter rules under PR #8811. The remaining two are a node image bump that moves `gpu-pool` to `v2026.06c` and a merged forward-fix for PR #8804, noted as "build green".

Only the release line carries a comment. It places the onset of errors for a sample incident, INC-2030, at 16:12, two minutes after `r-4412` went to prod, and the alert at 16:52. That incident, like the versions, pull request numbers and timestamps around it, is invented sample data for testing.